**I'm new to this. I assumed anything our bootstrap server sends to Claude Desktop is applied silently. Is that right?**

Only sometimes. Claude Desktop can ask the user to approve certain values from a bootstrap server (the HTTPS endpoint that returns each user's configuration) before applying them. These are values that point at local commands and credential files, change where a user signs in, or change where requests are sent. Examples include `inferenceCredentialHelper` and its related keys, `inferenceVertexCredentialsFile`, the AWS profile keys, the inference base URL keys, and connector or marketplace entries that name a local command or helper.

The prompt appears by default when `bootstrapUrl` came from a local configuration file or user-scope registry policy. With machine-scoped device management, values are trusted by default. The `trustBootstrapDelivery` key overrides either default.